**What does "Beta Service" mean for Linked billing, and which terms cover it?**

Linked billing, which charges Claude API requests to a customer's Claude organization, is built on Claude Platform OAuth, and Claude Platform OAuth is a Beta Service. The label means prerelease software. Anthropic provides it under your agreement with Anthropic, for example the [Commercial Terms of Service](https://www.anthropic.com/legal/commercial-terms), together with the [Service Specific Terms](https://www.anthropic.com/legal/service-specific-terms).

Two warnings come with that status. First, endpoints, parameters and behavior can change while the beta runs, so an integration that works today may need updates. Second, the service might not be suitable for production use, which matters when you decide whether paying customers should depend on it yet.